Dismissal is an action limited to the `admin` role in risk detection, the self-hosted Claude Managed Agents feature that flags risky agent sessions. **Dismiss session** takes the flag off a session for everyone in the workspace, and you can't undo it. The session isn't permanently exempt, though, because a later review can flag it again. The `developer` and `user` roles can't dismiss sessions.